The self-hosted runner in Claude Code 2.1.341 gained `--health-host 127.0.0.1` and a `/readyz` page on the orchestrator. The git commands that start a session changed, so a `git` wrapper must allow new ones such as `symbolic-ref`, `for-each-ref`, `version` and fetches into `refs/worktree/`. Sessions with very long tool lists also start differently: a wrapper script must pass on `--session-args-file`, `--sdk-url` and `CLAUDE_CONFIG_DIR`, and must start version 2.1.341 or newer.